**Files.Read, Files.Read.All and Sites.Read.All in Claude's Microsoft 365 connector**

Three delegated permissions give Claude's Microsoft 365 connector read access to OneDrive and SharePoint. Files.Read reads the user's files, Files.Read.All reads all files the user can access, and Sites.Read.All reads items in SharePoint sites. SharePoint search runs across the entire tenant with the permissions of the user who connected. The connector doesn't support restricting that search to specific sites.